**Q: Two Claude Tag bundles, both with a credential for the same request. One is on the workspace, one is on the channel. Which gets used?**

The channel's. Claude Tag bundles apply at three levels, called scopes: **Slack** (every connected workspace and channel), a workspace (all channels in it), and a single channel. Because bundles inherit downward, a channel can end up with overlapping credentials from several scopes. When more than one credential covers a request, Claude uses the one from the narrowest scope.

In your case the channel is narrower than the workspace, so its credential is chosen. By the same rule, a workspace-level credential takes precedence over one that comes from the **Slack** baseline.